Kyna Fong, the CEO of Elation Health, gave two reasons for the company's choice of AI model for its primary care electronic health record. Fong said: "We chose Claude by Anthropic for the strength of its model and its reputation for responsible AI." In Fong's account, "That balance of performance plus trust was a decisive factor." The remarks appear in Anthropic's customer story about Elation Health.